Pulling styling from a website, generating text variations for different target companies and conducting basic research were three things that early large language model features could do at one sales-asset company. They worked as isolated capabilities: every task required its own well-defined guardrails, and new combinations of them were not possible. Anthropic's customer case study describes this as the challenge faced by Mutiny, whose work with large language models started in 2022.